**Faster responses that turn out to be empty**

After a latency change, some Claude API requests with thinking enabled return sooner but contain no answer. The change lowered the per-response token ceiling to roughly the length of the expected reply. Thinking and tool calls count against that ceiling too, so it can be reached before the reply begins. The parameter involved is `max_tokens`. Advice on reducing latency sometimes suggests it as an output limit, but it is not a tuning knob and should serve solely as a backstop.